Two hours after an administrator pushed Claude out to Office users, a budget officer named Hank wrote in to say nothing had changed in Excel. A few colleagues had it already, and he assumed he'd been left off the list.

A delay like this is expected with the Claude for Microsoft 365 add-in, the Office add-in in early access in Claude for Government that opens Claude in a pane beside the file being edited. A deployment from the Microsoft 365 admin center can take up to 24 hours to reach every assigned user, so people may get it at different times. Users may also need to restart the Office application before the add-in shows up. Hank can close Excel, reopen it, and look again, and the rollout still has up to 22 hours in which to reach him.